An integrations engineer notices that the team's chat channel no longer receives messages from the build system. His instinct is to start auditing the build system's settings.

The example deploy-rollout triage reference in Anthropic's On-Call Kit says to look at the other end first. For any "A stopped talking to B" symptom, such as webhooks, notifications or callbacks, read B's access log for A's calls before theorizing about A. The example query, with `{{logs}}` standing for the team's log store, is:

```
(query: {{logs}} → receiver access log, filtered to the sender's path)
```

The log splits the problem in two, because no entries at all is a different incident than entries with errors. The reference names the single most common finding as a 403 whose identity surprised everyone.